**Making a tunneled MCP server available in claude.ai**

An Owner who has received a connector URL and authentication settings for a server behind a Claude Enterprise MCP tunnel registers it as a custom connector. In the standard procedure, **Tunnel OAuth configuration** stays off, and the type is **Web** whenever a type is requested. The Owner fills in the URL, confirms or types the name, picks the authentication settings and finishes with **Add**. The dialog opens from the **Add** or **Add connector** button, followed by the custom connector option, under **Organization settings > Connectors** in claude.ai.